Porting a tool-using Claude application from Python or Go to Rust means giving up one convenience. Those SDKs offer a beta tool runner that automates the agentic loop, but the Rust SDK doesn't have one. The work that the runner would do, namely running each tool Claude calls, sending back its result and keeping track of the conversation, falls to the application. This approach is known as the manual tool-use loop.